A freelancer inherits a real estate agency's virtual viewing page and must upgrade its meeting library to version 5. Before touching anything, she wants to check that the code entering the meeting passes everything it must.

For the Zoom Meeting SDK Web Client View, the Zoom plugin's Client View skill lists four required parameters of `ZoomMtg.join()`. `signature` is an SDK JWT that comes from the backend, and from v5.0 onward it must include the appKey prefix. `meetingNumber` is the meeting or webinar number, as a string or a number. `userName` is the display name. `passWord` is the meeting password, spelled with a capital W.

Her review therefore has two points to watch: the backend's signature needs the prefix for v5.0, and the key must read `passWord`.

```javascript
ZoomMtg.join({
  signature: signature,
  meetingNumber: meetingNumber,
  userName: userName,
  passWord: passWord
});
```